Claude Managed Agents (beta) supports 20 models, grouped here by family:

- Fable: `claude-fable-5-2`, `claude-fable-5-1`, `claude-fable-5`
- Mythos: `claude-mythos-5-2`, `claude-mythos-5-1`, `claude-mythos-5`, `claude-mythos-preview`
- Opus: `claude-opus-5-6`, `claude-opus-5-5`, `claude-opus-5`, `claude-opus-4-8`, `claude-opus-4-7`, `claude-opus-4-6`, `claude-opus-4-5-20251101`
- Sonnet: `claude-sonnet-5-6`, `claude-sonnet-5-5`, `claude-sonnet-5`, `claude-sonnet-4-6`
- Haiku: `claude-haiku-5-5`, `claude-haiku-4-5-20251001`

An agent names the model that powers it in its required `model` field.